**Q: I was planning to deploy my Claude Agent SDK app like any stateless API wrapper. Is there a reason that won't work?**

Yes. The Claude Agent SDK doesn't behave like a thin, stateless client. It launches a `claude` CLI subprocess and supervises it, and that subprocess has its own shell, its own working directory, and session files written to disk. Each agent you have running is a long-lived process attached to local state on the machine where it started.

Three parts of your deployment design follow from that: how you allocate resources to the container, how you keep sessions persisted, and how you scale when you serve multiple tenants. Plan for processes and disk state, not just for request handlers.